A partial cache read in Claude API prompt caching occurs when the system prompt changes while the tools stay the same. The request reads the tools from the cache and writes the new system prompt to it, so the application pays only for processing the part that actually changed. One condition applies: the tools alone must reach the minimum cacheable length, or no partial read takes place.